**Q: I assumed that using Claude Code through Bedrock means exposing an AWS access key and secret key. Is there any way around that?**

Yes. Claude Code can be used via Bedrock or Vertex without exposing a secret key or access key, and the Bedrock and Vertex setup guides show how to enable this.

On Bedrock you have two example routes. One is to configure the AWS CLI first:

```bash
aws configure
```

After that, add the necessary configs and run Claude Code with Bedrock. The other route is Bedrock API keys, an AWS feature that provides API keys for Bedrock usage and doesn't require full AWS credentials. If you use Vertex instead, follow the Vertex setup guide for Claude Code.